The Optimization Function Selection skill, found in the bio-research plugin of Anthropic's knowledge-work-plugins repository, scores research projects on two-axis evaluation frameworks and lists warning signs that something is off. Four of them are: being unable to articulate which framework applies, scoring LOW on both axes, a project type and evaluation framework that don't match, and never explicitly discussing impact assessment.